The symbols ○ ◐ ● were introduced in Claude Code 2.1.72 on March 10, 2026, to stand for low, medium, and high effort. That release cut the list to those three levels by removing max, and `/effort auto` returned the level to its default. Changing effort in the middle of a response became possible a day later in version 2.1.73 (March 11, 2026), which made `/effort` usable during a reply just as `/model` was.